**Opening Developer Tools in Claude Desktop on Mac or Windows**

Pressing `Ctrl+Shift+I` on Windows, or `Cmd+Option+I` on a Mac, brings up Claude Desktop's Developer Tools, which help when an MCP App (an app shown with a Model Context Protocol tool call) misbehaves. One setup step comes first. Under **Help > Troubleshooting** there is an option named **Enable Developer Mode**; clicking it switches on Developer Mode. A new menu called **Developer** appearing in the menu bar shows that the step has taken effect.